Saving `response.model` is the last step of a self-written Claude refusal retry in the Anthropic Python SDK. After one model returns `stop_reason: "refusal"` and a second one answers, this attribute holds the ID of the model that replied, such as `claude-sonnet-5-5`. The application records that ID alongside the conversation and passes it as `model` on later turns, which keeps the conversation on the second model.